Among the multi-select filters that the tres-ledger-link skill documents for TRES Finance ledger URLs, four take IDs of the things they are named after: `assets`, `automations`, `applications` and `protocols`. Three more take other kinds of values. `functions` holds decoded function names, `methodIds` holds 4-byte hex method IDs, and `transactionHash` holds one or more transaction hashes. Multiple values are comma-joined in each case. The skill is part of the TRES Finance plugin for Claude Code.

```
?methodIds=0xa9059cbb
```